**Q: After going from Claude Team to Enterprise, where do I check the spending caps on individual people?**

Open Organization settings > Usage. That is where to review per-user spend limits, meaning the caps set on individual members. This review is recommended after any Team to Enterprise migration, whether you used the self-serve flow or the sales-assisted one. Go through the limits for all members rather than a sample. Wherever a limit no longer fits how your Enterprise plan is configured, you can either adjust it to a different amount or clear it altogether.